During a red-team exercise, a tester has an agent request a path containing a line break followed by text formatted like a genuine allowed-connection entry. She expects a fake record to appear, and none does.

The audit collector in the openshell-policy reference (anthropics/claude-quickstarts) receives each event from the OpenShell gateway as its own gRPC message. A newline that an agent plants in a path stays inside that one event, which fails the strict parse and is dropped, so no forged second event begins. Reading the supervisor's stderr line by line would not have this property.

One avenue remains open to the agent. It can make more use of a rule that it legitimately holds, which keeps the rule alive through `shrink`, the step that revokes unused grants. The design counts that as real use.